The "Always start with the default model and effort level" switch in Claude Enterprise makes new conversations begin on the defaults. It works in chat, Claude Cowork, Claude Code, Claude for Microsoft 365, Claude Design, and Claude Science. Roles that set their own default model have the same switch in the role editor. Sticky defaults upgrade automatically: when a launch changes the default model, the sticky model moves to the new default.